**Q: Is Northwind Marketplace a real company whose rules ended up in Anthropic's cookbook repo?**

No. Northwind Marketplace is a made-up marketplace, and its third-party listing policy is example data. The file sits in Anthropic's claude-cookbooks GitHub repository at `capabilities/content_moderation/data/product_listings/policies.md`, as part of the content moderation recipe. That recipe, titled "Content policy enforcement with Claude", shows how to turn a written content policy into rules a program can enforce, and the Northwind document gives it a sample policy to work from. Its title is "Third-Party Listing Policy — Northwind Marketplace", and it covers the listings that sellers create.